**Stopping programmatic invocation of a slash command**

To keep the SlashCommand tool from running a Claude Code slash command programmatically, the author adds one Boolean setting to the frontmatter, the YAML metadata between `---` lines at the start of the command file. Nothing forces an author to include it, and when it is left out its value is false. Anthropic's plugin-dev plugin, in the repository anthropics/claude-plugins-official, documents this setting as `disable-model-invocation`:

```yaml
---
description: Approve deployment to production
disable-model-invocation: true
---
```